# Worked Example: Deleting a Skill Version on Claude Platform on AWS

A developer wants to remove one outdated version of a skill through Claude Platform on AWS, using the Claude API's beta Delete Skill Version endpoint. She has the skill's identifier in `SKILL_ID` and the version ID in `VERSION`, two strings that fill the path parameters `skill_id` and `version`.

She builds the request in three parts. The address comes first: the host is `aws-external-anthropic.$AWS_REGION.api.aws`, followed by the skill version path. Signing comes second: curl's `--aws-sigv4` option produces an AWS SigV4 signature from the access key and secret key given to `--user`, and the session token goes in `x-amz-security-token`. The Anthropic headers come last.

```bash
curl https://aws-external-anthropic.$AWS_REGION.api.aws/v1/skills/$SKILL_ID/versions/$VERSION \
    -X DELETE \
    -H 'anthropic-version: 2026-10-21' \
    --aws-sigv4 "aws:amz:$AWS_REGION:aws-external-anthropic" \
    --user "$AWS_ACCESS_KEY_ID:$AWS_SECRET_ACCESS_KEY" \
    -H "x-amz-security-token: $AWS_SESSION_TOKEN" \
    -H "anthropic-workspace-id: $ANTHROPIC_AWS_WORKSPACE_ID"
```

Of the endpoint's three optional headers, this request sends two, both strings: `anthropic-version`, set to `2026-10-21`, and `anthropic-workspace-id`, set to her AWS workspace ID. The third, `anthropic-beta`, takes an array of AnthropicBeta values and is absent here. That absence matches her choice of a version ID, since a request with the `skills-2025-10-02` beta header would address the version by Unix epoch timestamp instead.